Once an alternate-source quote request has been released, work remains: drafting an email to each supplier, which the buyer sends, tracking and chasing responses, putting returned bids into a single shape for comparison, and recommending. The decision belongs to the buyer, with the decider and the time recorded. In Anthropic's Claude for Manufacturing plugin this all falls after the two-gate `supplier-escape-to-alternate-source` chain has finished, adds no further gate to it, and is carried on by `supplier-quote-request`.